# Code review: a shell script that starts a Claude Code background session

The script under review starts a background session (a Claude Code conversation that runs without an attached terminal) and then reads its logs.

```bash
cd ~/work/api
claude -- --bg "investigate the flaky test"
claude logs "$SESSION_ID"
```

**Line 2, flag position.** Move `--bg` ahead of the bare `--`. Claude Code v2.1.299 began treating `--bg` and `--background` as the flag only when they come before any bare `--` separator and are not the value of another flag, and it refuses an ambiguous position without guessing. The change fixed a real hazard: earlier, a prompt or reply consisting of `--bg` or `--background` could be mistaken for the flag and spawn background sessions repeatedly, with the text never delivered.

```bash
claude --bg "investigate the flaky test"
```

**Line 2, workspace trust.** Since v2.1.281, `claude --bg` and the commands that restart a session have checked workspace trust for the session's directory first. A script has nowhere to show the trust dialog, so an untrusted directory makes the command exit with `Workspace not trusted`. Accept the dialog once from a terminal in `~/work/api` before relying on this script.

**Line 3, the ID.** Part of the session's name works here too. Version 2.1.290 allowed that for `claude logs` and for `claude attach`.

**Version spread.** Agent view, the `claude agents` screen that manages these sessions, is in research preview and has evolved fast. Teammates on older versions may see different behavior, and if the script later calls `claude agents` with a flag that their version lacks, it will fail with an `unknown option` error.